**Q: My bot from the Zoom plugin's chatbot setup guide is only on my laptop so far. How do I try it out locally?**

The Zoom plugin's Team Chat chatbot setup guide uses ngrok to expose the local server at an HTTPS URL. Install ngrok globally through npm and start the bot's server. Then open a new terminal and point ngrok at port 4000, the server's default port.

```bash
npm install -g ngrok

node server.js

# in a new terminal
ngrok http 4000
```

Copy the HTTPS URL that ngrok gives you, which looks like `https://abc123.ngrok.io`. The guide's next step adds `/webhook` to that address and enters it as the Bot Endpoint URL in Zoom Marketplace, under Features and then Team Chat Subscription.